**We don't have anyone reviewing security or compliance logs, and there's no plan to start. Do we have to switch on the Compliance API for Claude Enterprise anyway?**

You can leave it off for now. When no review process exists and none is planned, keeping the Compliance API off is a recognized choice, provided you write down the condition that will trigger turning it on. Understand the cost first. The Compliance API is the record that carries conversation content, such as chat data and file content. For the whole period before it's enabled, you will have no content record to consult if someone later asks what was said or shared. Audit logs won't fill the gap, since they hold metadata only, without prompts or completions.